A developer asks `claude-opus-5-6` for a simple unit conversion and gets a direct answer, with no commands run, even though a sandbox was available. That is the expected behavior of Claude with the Claude API's code execution tool, and it extends to simple arithmetic, well-known math facts, simple translations, and requests that are factual, conversational or creative. When a case is borderline and the developer wants code to run, an explicit instruction in the prompt is the way to get it, for example "run code to verify this."